To stop the transcript from dimming when a dialog such as `/model` opens, a Claude Code user sets `CLAUDE_CODE_DIM_BEHIND_DIALOGS=0`. To remove the clickable image thumbnails shown in Ghostty and kitty, the setting is `CLAUDE_CODE_IMAGE_THUMBNAILS=0`. Both behaviors arrived with Claude Code 2.1.353, alongside hover tooltips giving a link's address and a hand pointer over buttons and links in Ghostty, kitty and foot. All four belong to fullscreen, and users on third-party providers don't get them.